**Worked example: reading a Claude Cowork incident review prompt**

A support lead needs a customer postmortem for incident INC-4417 and gives Claude Cowork this prompt, with the folder `Support / Incidents / INC-4417` selected in the chat bar:

```
Draft the customer-facing incident review for INC-4417. Pull the war-room thread, tickets from the impact window, deploys from the prior 24 hours, and direct customer quotes. Reconstruct the timeline, quantify how many customers were impacted and for how long, and write the first cut in our template with recommended remediation owners.
```

Four phrases carry most of the weight.

*"Customer-facing."* The audience is named in the opening words, and that changes the register. The result is the document that customer success managers (CSMs) forward, not the engineering retro.

*"Tickets from the impact window, deploys from the prior 24 hours."* These set a time range. Because tickets and deploys are bounded by the incident's timestamps, the list of suspect changes stays short and relevant.

*"Direct customer quotes."* Leadership pays attention to the voice of affected customers, so the prompt requests quotes explicitly instead of hoping they turn up.

*"How many customers were impacted and for how long."* This wording forces a number, and a number is what the support lead can bring to the conversation about service-level agreement (SLA) credits.

The remaining clauses define the deliverable: a reconstructed timeline, a first cut written in the team's own template, and recommended owners for remediation. To reuse the prompt for another incident, replace INC-4417 with the new identifier and keep the audience, time range, quotes and impact clauses in place.